A production scheduler at a garden tools company has finished her spring plan. It works if orders arrive as forecast, parts come on time and every line keeps running. She has seen enough seasons to doubt all three assumptions and wants to learn how the plan holds up when they fail.

Optilogic's Claude Marketplace listing says the product can stress-test a plan against real-world variability. Its examples are demand swings, delayed lead times and capacity shocks. A lead time is the wait between ordering something and receiving it, and a capacity shock is a sudden change in how much can be produced or handled. Those three examples correspond to her three doubts. Optilogic connects Claude to its supply chain platform, so she adds it to Claude and authorizes access with a free or paid Optilogic account.